**Q: How can I tell whether prompt caching is really doing anything on my Claude API requests?**

Watch the cache-read token count in each response's usage data (`r.usage` for a response `r` in the Python SDK). It counts tokens reused from a previously stored prompt prefix. The count stays at zero when caching is off, and also when caching is on but the prefix changes between calls. On a hit, later calls read the whole prefix. In the Claude Cookbook's auto-caching demo on Opus (August 9, 2026), call 1 wrote 13097 tokens and read 0, then call 2 read 13097 and wrote only 26. A zero on the call that first writes the cache is expected, so check the calls after it.